The web fetch tool's `max_uses` parameter counts fetches per turn, and in the Claude Messages API a turn can span several requests. A request continues a turn when it resumes after `pause_turn` or when its last message contains only `tool_result` blocks. Fetches from earlier requests in that turn count against the limit. The exception is fetches that Claude ran from code execution through dynamic filtering, the feature that filters fetched content with code.